**curl one-liner to pull Claude Academy enrollments?**

This calls the List Academy Enrollments endpoint, which reports your organization members' progress in Claude Academy courses:

```bash
curl https://api.anthropic.com/v1/organizations/academy/enrollments \
    -H 'anthropic-version: 2026-10-21' \
    -H "Authorization: Bearer $ANTHROPIC_API_KEY"
```

Put an Admin API key with the `read:academy` scope in `ANTHROPIC_API_KEY`, since that is the credential the endpoint accepts. With no query parameters, you get up to 20 enrollments, sorted by `created_at`, newest first. The call is for Claude Enterprise organizations; it isn't offered to Claude Platform (Claude Console) organizations or to those with HIPAA readiness enabled.